**Old versions on disk after a self-hosted Agent Proxy update**

The self-hosted Agent Proxy's previous Claude Code and previous proxy version should both stay on disk after an update. Keep them until a runner's session has worked through the updated proxy. That milestone is separate from the checks made right after the restart, which are a `200` from the `/readyz` endpoint and check marks in the output of `claude self-hosted-agent-proxy doctor`.